**A glossary the agent should look up but never revise**

A support agent needs a product glossary that lives in a memory store, and its sessions should leave the stored entries as they are. In Claude Managed Agents (beta), on a self-hosted environment, you want two behaviors: no uploads from the glossary's directory, and file tools that refuse to touch it. Both come from attaching the store with `access: "read_only"`. Your worker then sends nothing back, and `write` and `edit` refuse changes there. Shell commands run through `bash`, plus sandbox-served custom tools and MCP servers, remain able to alter the downloaded copy on disk.